**Four mistaken assumptions about memory history in Claude Managed Agents**

Developers who are new to memory stores (persistent, workspace-scoped sets of text files called memories; public beta under `agent-memory-2026-07-22`) can misjudge how history behaves. The names below are from the Python SDK.

**"Overwriting a memory destroys the old text."** It does not. Each mutation adds an immutable memory version with a `memver_...` ID, and versions build up over the whole lifetime of the parent memory. That history is what makes audit and rollback possible. It also means that overwriting a leaked secret leaves the secret in an earlier version.

**"The version list is broken, because it shows no text."** `memory_versions.list` returns metadata only unless told otherwise. Setting `view="full"` includes `content`:

```python
for v in client.beta.memory_stores.memory_versions.list(store.id, view="full"):
    print(v.id, v.content)
```

**"I must download everything and sort it myself."** The list already arrives newest-first and in pages. It can be filtered by `memory_id`, `operation`, `session_id` or `api_key_id`, and bounded in time with `created_at_gte` and `created_at_lte`.

**"Redaction erases the record that a change happened."** Redacting a historical version removes what was written and keeps the evidence of who wrote it and when. The cleared fields are `path`, `content`, `content_size_bytes` and `content_sha256`, while the actor, the timestamps and everything else stay in place. Because `path` is among the cleared fields, a redacted version no longer reveals the file name either.

```python
client.beta.memory_stores.memory_versions.redact(version_id, memory_store_id=store.id)
```

This call is intended for leaked secrets, PII and user-deletion requests. Credentials belong in vault `environment_variable` credentials and should never be written to a memory store.